**"ProcessTransport is not ready for writing"**

"ProcessTransport is not ready for writing" is the Claude Agent SDK error raised when `rewindFiles()` (TypeScript) or `rewind_files()` (Python) is called after iteration through the response has finished. The connection to the CLI process closes when the loop completes. Rewinding after the stream completes requires resuming, so resume the session with an empty prompt and call rewind on the new query. In Python, with the saved session ID and checkpoint UUID:

```python
async with ClaudeSDKClient(
    ClaudeAgentOptions(enable_file_checkpointing=True, resume=session_id)
) as client:
    await client.query("")  # Empty prompt opens the connection
    async for message in client.receive_response():
        await client.rewind_files(checkpoint_id)
        break
```